BlockchainQuery, the Claude marketplace plugin for blockchain data, supports six protocols: EVM, Solana, Cosmos, Sui, Near and Tron. Two of them span many networks. EVM (Ethereum Virtual Machine) support includes Ethereum, Arbitrum, Base, Polygon, Optimism and 35+ more. Cosmos support includes Osmosis, Pocket, Akash and 10+ more. Across all six protocols, the plugin's listing puts the total at 60+ networks.